How does a team tell when one AI agent is no longer enough? A technical director at an architecture firm asked this while planning next year's internal tools. Anthropic's article "Building multi-agent systems: When and how to use them," dated January 23, 2026, offers three signals that a single agent has been outgrown.

The first is that it approaches its context limits, routinely using large amounts of context while performance degrades. The second is that it manages too many tools, and at 15-20+ the model spends significant context and attention understanding its options. The third is that its work splits into parallelizable subtasks, independent pieces that could run at the same time. Anthropic adds that these thresholds will shift as models improve and are practical guidelines, not fundamental constraints, so the director should expect to revisit them.